**Comparison: Three Ways to Deliver a Claude Skill**

Anthropic's "The Complete Guide to Building Skills for Claude" describes three routes for delivering a skill, which is a folder of instructions that teaches Claude a workflow. The individual and organization routes reflect the distribution model as of January 2026.

| Route | How it works | Management |
|---|---|---|
| Individual | The user downloads the skill folder, zips it if needed, and uploads it to Claude.ai via Settings > Capabilities > Skills, or places it in the Claude Code skills directory | The user installs it |
| Organization | Admins deploy skills workspace-wide | Automatic updates and centralized management |
| API | Applications, agents and automated workflows use skills programmatically | Version control and management through the Claude Console |

**Individual versus organization.** The individual route has a person fetch the folder and install it in Claude.ai or Claude Code. In the organization route, which shipped on December 18, 2025, an admin deploys the skill to the whole workspace, updates arrive automatically, and management is centralized.

**Where the API differs.** The API route serves software. The guide names it the best surface for three cases: applications that use skills programmatically, production deployments at scale, and automated pipelines and agent systems. Developers on this route handle versions and management in the Claude Console, and skills work with the Claude Agent SDK for building custom agents. The guide notes that skills in the API require the Code Execution Tool beta.